**Getting the content of a plugin version in Go**

The content of an organization plugin's version is served at /v1/organizations/plugins/{plugin_id}/versions/{version}/content through a GET request. A Go caller receives it as a plain `*http.Response`, with no `anthropic.BetaPluginVersion` or other typed struct wrapped around it. The version goes in the positional string slot; the plugin ID does not belong there. In Anthropic's Go SDK the beta method for this job is `Download`, on `client.Beta.Organization.Plugins.Versions`.

```go
client.Beta.Organization.Plugins.Versions.Download(
    ctx context.Context,
    version string,
    params anthropic.BetaOrganizationPluginVersionDownloadParams,
) (*http.Response, error)
```